# Conversation activities in the Compliance API feed

The Compliance API endpoint `GET /v1/compliance/activities` returns a paginated list of activities for the authenticated tenant. Each activity has a `type` naming the event and an `actor` identifying who caused it. Four of these types describe what users do with Claude conversations and with chat snapshots, which a user creates in order to share a chat.

A change to a conversation's settings produces `claude_chat_settings_updated`. Its `claude_chat_id` field holds the tagged ID of the conversation, in a form such as "claude_chat_01HX...". When the chat belongs to a project, `claude_project_id` names that project. This second field is optional and can be null, since not every chat sits in a project.

The remaining three types follow a snapshot through its life.

- `claude_chat_snapshot_created` appears when a user creates, or shares, a snapshot. Both `claude_chat_id` and `claude_chat_snapshot_id` are required strings, so the record ties the snapshot to its conversation.
- `claude_chat_snapshot_viewed` appears when someone views a snapshot. Authenticated views and public, unauthenticated views are both covered by this one type.
- `claude_chat_snapshot_deleted` appears when a user deletes, or unshares, a snapshot.

The viewed and deleted records guarantee less than the created record does. Each always has `claude_chat_snapshot_id`, but `claude_chat_id` is optional on them and may be null. The snapshot ID is therefore the one identifier present on all three snapshot types. To connect a view or a deletion with its conversation when the chat ID is missing, match its `claude_chat_snapshot_id` against the `claude_chat_snapshot_created` activity for the same snapshot, which holds both IDs.